**Q: PHP backend, TypeScript dashboard, Python cron jobs. How is the Claude rate limits resource spelled in each SDK?**

Every Anthropic SDK exposes the Rate Limits API at two places on the client, one for organization limits and one for workspace limits. For your three languages:

| SDK | Organization limits | Workspace limits |
|---|---|---|
| Python | `client.organization.rate_limits` | `client.organization.workspaces.rate_limits` |
| TypeScript | `client.organization.rateLimits` | `client.organization.workspaces.rateLimits` |
| PHP | `$client->organization->rateLimits` | `$client->organization->workspaces->rateLimits` |

Python spells the last part in snake case, while TypeScript and PHP use camel case, and PHP chains with `->`. In all three, the workspace resource sits under `workspaces`, which is itself under `organization`. These are Admin API endpoints, so each service needs Admin API credentials; the SDK's default client reads the Admin API key from `ANTHROPIC_API_KEY`.